**Which limit did the Claude Tag Bundle reach?**

A Bundle in the Claude Tag API (beta, Claude Enterprise only) has one limit on credentials and another on domain entries, the items that allow or block hosts. Reaching either one produces status `400`, so the status can't tell them apart. The message and the code can. "the bundle holds as many credentials as it can" belongs to the credential limit and carries `credential_limit_exceeded`. "the bundle holds as many Bundle Domains as it can" belongs to the domain limit and carries `domain_limit_exceeded`.